The analyst pass is the third part of Step 4 in the eval workflow of Anthropic's skill-creator skill (claude-plugins-official repository). Claude reads the benchmark data and surfaces patterns that the aggregate stats might hide. The skill names three examples: assertions that always pass regardless of the skill, which it calls non-discriminating; high-variance evals, which are possibly flaky; and time/token tradeoffs. What to look for is described in `agents/analyzer.md` under "Analyzing Benchmark Results".